**`scripts/run.sh` and unpausing Daily brief**

`scripts/run.sh` in Anthropic's Daily brief quickstart starts a run right away and waits for it. It then prints the agent's last message, any source the agent could not read, and the run record that was written. Setup leaves the schedule paused, so once a run looks right the user turns it on with the deployment ID that setup printed:

```bash
ant beta:deployments unpause --deployment-id <the depl_ id setup printed>
```